Tunde has switched Claude Code over to Amazon Bedrock for his university lab by setting `CLAUDE_CODE_USE_BEDROCK=1` and nothing about models. Before inviting the grad students in, he wants to know which model will answer their prompts.

With no pinning variables set, the primary model for Claude Code on Amazon Bedrock is Opus 5.6. In a `us-*` region on the Invoke API, that is for example `us.anthropic.claude-opus-5-6`. One exception applies on the Invoke API: his region can keep him on an older model version.

Tunde has something to check first. Claude Opus 5.6 has data retention requirements on Amazon Bedrock, and he should review them before he deploys. If he would rather name the Opus version himself, he pins it:

```bash
export ANTHROPIC_DEFAULT_OPUS_MODEL='us.anthropic.claude-opus-4-8'
```